**Q: Are the thresholds in `qc_analysis.py` fixed? I figured I'd need to edit the script to change them.**

They are adjustable from the command line. The `qc_analysis.py` script in the single-cell-rna-qc skill of Anthropic's Bio-Research plugin accepts these parameters:

- `--output-dir`: output directory
- `--mad-counts`, `--mad-genes`, `--mad-mt`: MAD (median absolute deviation) thresholds for counts, genes and mitochondrial percentage (MT%)
- `--mt-threshold`: hard mitochondrial % cutoff
- `--min-cells`: gene filtering threshold
- `--mt-pattern`, `--ribo-pattern`, `--hb-pattern`: gene name patterns for different species

Running the script with `--help` shows the current default values.